**The SDK Architecture Pattern for Zoom Video SDK for Web**

The SDK Architecture Pattern, kept in `concepts/sdk-architecture-pattern.md` of the Zoom plugin's video-sdk/web skill (anthropics/knowledge-work-plugins), is the skill's universal formula for the Zoom Video SDK for Web: Create Client → Init → Join → Get Stream → Use. The skill says that once a developer understands this formula, they can implement any feature. Its last three steps correspond to calls like these:

```javascript
await client.join(topic, signature, userName, password); // Join
const stream = client.getMediaStream();                  // Get Stream
await stream.startVideo();                               // Use
```